**I set my plugin's `headersHelper` to `./mint-registry-token.sh`, figuring Claude Code runs it from the user's project folder. Why isn't it found?**

The working directory is the Claude Code configuration directory, which is `~/.claude` or `CLAUDE_CONFIG_DIR`. A relative path resolves against that directory, so Claude Code isn't looking in the user's project.

Give an absolute path or a command on `PATH`:

```json
"headersHelper": "/opt/bin/mint-registry-token.sh"
```

Claude Code runs the command through `sh`, or through `cmd.exe` on Windows. This holds for a `headersHelper`, the command that prints HTTP headers for marketplace fetches and archive downloads, on either a marketplace's `url` source or a plugin entry. The feature requires v2.1.238 or later.